`client.Beta.Vaults.New` is the method in the Anthropic Go SDK that creates a vault for Claude Managed Agents. A vault is a store for the credentials that a session uses with MCP servers. The method takes a context and `anthropic.BetaVaultNewParams`, where `DisplayName` is a plain Go string and `Metadata` is a `map[string]string`. The metadata can link the vault to a user ID from your own system.

```go
vault, err := client.Beta.Vaults.New(ctx, anthropic.BetaVaultNewParams{
    DisplayName: "Alice",
    Metadata:    map[string]string{"external_user_id": "usr_abc123"},
})
```